**Token threshold compaction didn't run again**

Suppose an agent on the Claude API relies on compaction at a token threshold, or on tool result clearing, and notices that neither ran again during a request. A failed strict tool call earlier in that request can explain it: after one, both features might wait for the next request. The trigger is a mismatch under strict tool use, meaning a call to `strict: true` tooling with input outside the schema or with the name of a client tool that wasn't provided.